**Reasoning that continues after each lookup**

Some decisions depend on data that arrives midway. In Anthropic's illustrative inventory agent for the Claude API, `claude-opus-5-6` with adaptive thinking first decides it needs the MUG-7 product record. Once that record returns, it reasons that the lead time of supplier SUP-2 is needed and looks it up. When the supplier record arrives, it reasons once more, noting a gap of about 1 week, and then replies. Thinking anew after every tool result in this way is called interleaved thinking.